The engineers who know what happened on a disputed installation have not yet been interviewed, and Hannah, a deputy general counsel at an equipment supplier, cannot tell whether the other side's demand letter has the facts right. She wants to reply without giving anything away.

Option B of the `/demand-received` skill covers her position. The skill belongs to the litigation-legal plugin in Anthropic's claude-for-legal repository, and Option B is the holding letter. It fits when counsel needs time to investigate and does not want to concede anything or trigger the sender's deadline math. The skill is plain about the limit: a holding letter does not resolve anything, and what it buys is 2-4 weeks. The next step it lists for this option is a short acknowledgment draft.